A café owner spends much of her working day chatting with Claude and now needs new printed menus. She would like to look through what a print shop offers, settle on a version, see the cost and check on delivery without opening a separate website for each step.

The Print.com connector for Claude covers this. Published by Print.com BV and listed on the Claude marketplace, it brings Print.com's online-print platform into Claude. A connector here is an add-on that gives Claude tools for working with an outside service. Once she adds it to Claude, she can browse the Print.com catalogue, configure and price print products, get shipping estimates and manage her Print.com orders. All of it happens through natural conversation, so she stays inside Claude from the first question to the order check.